**Three error messages for what looks like one bug**

*A retry bug re-sends results for tool calls that already ended. Logs show three different 400s from the Claude Messages API. Three problems or one?*

One. A call accepts no more results after its final result. The message depends on the call's history:

* `each tool_use must have a single result`: no response from Claude lies between the final result and the extra one.
* `was sent after the call ended`: the call had a running result (`status: "running"`), then a final one, then the extra one.
* ``unexpected `tool_use_id` found in `tool_result` blocks``: the call's first result was already final, so the call was never async.

In all three cases, drop the result that came after the final one.